**When a Claude Code command needs more than one file**

If a custom command in Claude Code needs a script or another supporting file, turn it into a skill. Take `/deploy` as the example: its file, `.claude/commands/deploy.md`, moves to `.claude/skills/deploy/SKILL.md`. Nothing changes in what you type, because a skill's command comes from its folder name. The folder here is called `deploy`, which keeps the command as `/deploy`.